**Diagnosing a skill that does nothing, from Claude to Claude Code**

Skills supply Claude with specialized knowledge and workflows. When one seems inactive, check these layers in sequence.

**Layer 1: code execution.** Skills need the code execution environment. A hidden Skills section or greyed-out skills suggest it is disabled. Free, Pro, Max, and Ultra users turn it on under Settings > Capabilities. On Team and Enterprise plans it sits in the "Policy" tab of Organization settings > Plugins & skills, so raise it with your organization's owner.

**Layer 2: the skill itself.** If skills are available but Claude ignores one, confirm it is toggled on in your skills list. Then read its description field, which should make clear when the skill is meant to be used, and make sure its instructions are clear and well-structured. Naming the skill in the prompt can also help, as in "Use my brand guidelines skill to create a presentation."

**Layer 3: sync to Claude Code.** This layer applies on Claude Code v2.1.273 or later, signed in with the same Claude account rather than an API key, and not running on a cloud provider such as Amazon Bedrock. Run:

```
/skills
```

Look under the heading "claude.ai sync," where skills from your Claude account are listed. If a skill you just enabled is missing, timing may be the reason. Skills sync at the start of a session, and Claude Code then looks for changes about every 10 minutes.

The sync is one-way, reading from your Claude account without ever modifying it. It therefore can't explain a skill that changed or was switched off in your account.